**Q: My understanding is that anything touching channel administrators in Zoom Team Chat needs an admin-level OAuth scope. Have I got that right?**

You have. For account-level Team Chat channels, the granular scope reference in the Zoom plugin of Anthropic's knowledge-work-plugins repository gives all three administrator endpoints a single scope ending in `:admin`, with no plain alternative.

Listing a channel's administrators takes `team_chat:read:list_administrators:admin`. Promoting channel members to administrators takes `team_chat:write:administrator:admin`. Demoting administrators in a batch takes `team_chat:delete:batch_administrators:admin`.

The resource name changes between the three: `list_administrators` for reading, the singular `administrator` for promotion, and `batch_administrators` for demotion. Promotion counts as a write action, while demotion counts as a delete.